**One directory, with SKILL.md at its root**

Before uploading a Skill to the Claude API, check how its files are arranged. Every file has to share a single top-level directory, and directly at the root of that directory there has to be a file called `SKILL.md`. A `SKILL.md` that exists only in a nested subfolder is not at the root. These conditions govern the files sent in `files[]`, the upload parameter of the beta Create Skill endpoint at `POST /v1/skills`.